A staff engineer owns a sprawling set of model instructions that nobody junior is allowed to rewrite. She wants to know how long an AI-led rewrite might take and how a team could check the result. Base44's experience, reported in Anthropic's July 15, 2026 customer story, is one case. The vibe-coding platform had Claude Fable 5 rebuild the Base44 system prompt, which has hundreds of permutations and whose rebuilding had been reserved for the most senior engineers. The work began with about an hour of back-and-forth questions. Claude Fable 5 then ran on its own for four hours and returned 90% to 95% of what the team needed. Using its A/B testing infrastructure, which compares versions against each other, the team measured the changes and shipped them that afternoon.